**`disableDesktopLocalSessions`**

`disableDesktopLocalSessions` is a setting in Claude Desktop on third-party (3P) that turns off local Code sessions. It is one of the options that administrators can set alongside SSH remote sessions, the Code sessions whose Claude Code engine runs on another machine reached over SSH. Remote sessions are enabled separately, by allowing hosts with `sshHostAllowlist`, and they require Claude Desktop 1.40609.0 or later.